**My employer has rights to the code I write. I assume that rules me out of contributing to the Anthropic Terraform project unless they sign a corporate agreement?**

A corporate agreement is only one of three routes. In section 4 of the Anthropic Terraform project's Individual Contributor License Agreement (CLA) v2.2, you represent that you are legally entitled to grant the license. Where your employer has rights to intellectual property you create that includes your contributions, you represent one of the following: you have received permission to contribute on the employer's behalf, the employer has waived those rights for your contributions to Anthropic, PBC, or the employer has executed a separate Corporate CLA with Anthropic.